**Linked billing compatibility: Claude model IDs**

Linked billing, a beta on the Claude API that bills requests to a customer's Claude organization, supports these models:

- Fable: `claude-fable-5-2`, `claude-fable-5-1`, `claude-fable-5`
- Mythos: `claude-mythos-5-2`, `claude-mythos-5-1`, `claude-mythos-5`, `claude-mythos-preview`
- Opus: `claude-opus-5-6`, `claude-opus-5-5`, `claude-opus-5`, `claude-opus-4-8`, `claude-opus-4-7`, `claude-opus-4-6`, `claude-opus-4-5-20251101`
- Sonnet: `claude-sonnet-5-6`, `claude-sonnet-5-5`, `claude-sonnet-5`, `claude-sonnet-4-6`
- Haiku: `claude-haiku-5-5`, `claude-haiku-4-5-20251001`

That makes 20 model IDs, two of them carrying date suffixes.